# Troubleshooting solo work with Claude Tag in Slack

These entries cover Claude Tag (`@Claude` in Slack) when you work in your own channel or in a one-to-one DM.

**A scheduled post arrives at an hour you didn't intend.** Schedules run in UTC. Check whether the scheduling message stated a timezone, and write it the way "every Friday at 3pm Pacific" does.

**An answer about another channel covers only part of its history.** Claude's Slack search reaches public channels in the workspace, which is why you can name one from your own channel. Search returns only what it finds. To read a channel's full history, Claude needs to be a member of that channel as well.

**`!fork` doesn't run.** The message `@Claude !fork #export-team <instruction>` should start a new thread in `#export-team`, using your thread as background, and leave a link in your channel. Confirm that the target is public, that you and Claude are both in it, and that your own channel is public.

**Claude can't reach the issue tracker or GitHub from your channel.** Ask `@Claude what can you access from this channel?` to see what is available, then have an admin add the missing connection. Scratch questions, channel digests, weekly status digests, and handoffs need none.

**Work done in a DM isn't known in a channel.** This is expected, because what Claude does in a DM sits outside channel and workspace memory. A DM session uses your own claude.ai connectors and bills your seat.

**A pull request from a DM isn't under your name.** DM work is attributed to you, but the Claude GitHub App authors pull requests.